During testing of a recruiting app, QA analyst Samir finishes the pre-interview equipment check, moves to another screen, and notices that the camera light is still on. Memory and network use also continue.

The check uses the Zoom Probe SDK, and the Zoom plugin's troubleshooting guide in Anthropic's knowledge-work-plugins repository calls this residual resource usage after diagnostics. Its symptoms are a camera indicator that remains active and memory or network usage that persists after leaving the page. The guide says to make these calls:

- Call `stopToDiagnoseVideo` and/or `releaseMediaStream`.
- Call `stopToDiagnose` on early exit.
- Call `cleanup()` on route or page teardown.

Samir puts that list in his bug report. The developers can then confirm that the app stops the video diagnostic or releases the stream, that leaving early triggers `stopToDiagnose`, and that `cleanup()` runs whenever the route or page is torn down.